**Where client-side fallback is available**

Client-side fallback, the Claude SDK middleware that retries refusals on models you list, is a beta feature for select models. It belongs to the Messages API alone, and Managed Agents doesn't offer it. Within the Messages API, support depends on the pairing of platform and model.

The widest coverage is twelve models: Claude Fable 5.2, Fable 5.1, and Fable 5; Claude Mythos 5.2, Mythos 5.1, and Mythos 5; Claude Opus 5.6, Opus 5.5, and Opus 5; Claude Sonnet 5.6 and Sonnet 5.5; and Claude Haiku 5.5. Four platforms share this full set: the Claude API, Claude Models on Google Cloud (Anthropic managed), Claude Models on Google Cloud (Google managed), and Microsoft Foundry (hosted on Anthropic).

Microsoft Foundry needs care because its two hosting options differ. Hosted on Azure, the feature covers just five models: Claude Opus 5.5, Opus 5, Sonnet 5.6, Sonnet 5.5, and Haiku 5.5. No Fable or Mythos model is included there, and Claude Opus 5.6 is absent too.

Two AWS platforms are easiest to remember as subtractions from the full set. Amazon Bedrock (bedrock-runtime) drops only Claude Mythos 5, which leaves Fable 5.2, Mythos 5.2, Fable 5.1, Mythos 5.1, Fable 5, Opus 5.6, Opus 5.5, Opus 5, Sonnet 5.6, Sonnet 5.5, and Haiku 5.5. Claude Platform on AWS drops the entire Mythos family, and keeps Fable 5.2, Fable 5.1, Fable 5, Opus 5.6, Opus 5.5, Opus 5, Sonnet 5.6, Sonnet 5.5, and Haiku 5.5.